Token budgets are tight on a home-brewing shop's assistant, which runs on `claude-haiku-5-5`. The developer hesitates to give it PDF know-how for supplier spec sheets, assuming the whole manual would sit in every conversation.

Agent Skills avoid that cost. Until a Skill is triggered, the context window holds just a short snippet of it, appended after the agent's core system prompt, at roughly 100 tokens per Skill. For a custom Skill named `pdf-processing`, distinct from the pre-built `pdf` Skill, the snippet reads:

```
pdf-processing - Extract text and tables from PDF files, fill forms, merge documents. Use when working with PDF files or when the user mentions PDFs, forms, or document extraction.
```

The first sentence states what the Skill can do, and the second states when to use it. The `SKILL.md` instructions enter context only once `claude-haiku-5-5` reads the file for a matching request.